`<workdir>/skills/<name>/` is the path where a self-hosted worker for Claude Managed Agents (beta) places each of the agent's downloaded skills. Here `<workdir>` is the worker's working directory and `<name>` is the skill's name, so with `/workspace` as the working directory the skills sit under `/workspace/skills/`. Anthropic's cloud sandboxes keep skills in `/workspace`. If your worker runs in any other working directory, update the agent's system prompt so that Claude can locate the skill files.